# `To allow a claude.ai connector, enter its address as serverUrl`

This Claude Code message concerns the way `serverName` entries match. Its instruction is specific to claude.ai connectors: when you want to allow one, supply the connector's address, and put that address in `serverUrl`. The message applies across the CLI, the Desktop app and cloud sessions, which all wrap the same Claude Code CLI.